**Q: What's the longest output I can ask for from each Claude model?**

On the Claude API, the maximum is either 128K or 64K output tokens, depending on the model.

| Maximum output | Models |
| --- | --- |
| 128K | Claude Fable 5.2, 5.1 and 5; Mythos 5.2, 5.1 and 5; Mythos Preview; Opus 5.6, 5.5, 5, 4.8, 4.7 and 4.6; Sonnet 5.6, 5.5, 5 and 4.6; Haiku 5.5 |
| 64K | Claude Opus 4.5, Claude Haiku 4.5 |

You set the limit for one request with `max_tokens`, which counts thinking tokens and text tokens together. A long stretch of thinking therefore leaves less room for the answer. The extended output beta raises the ceiling for some of these models, in batches.